Each public link to a Claude chat (Free, Pro, Max, and Ultra plans) is a long random string that can't be guessed, and Anthropic publishes no directory or sitemap of shared chats. Those protections don't cover where the link gets posted. If the person who shared the chat, or someone they sent it to, puts the link on a public site like a forum, social feed, or blog, anyone who finds it there can open it.